# Decision guide: building the model under the Clinical Trial Forecast simulation brief

An agent that builds the Monte Carlo simulation for the Clinical Trial Forecast skill (anthropics/life-sciences repository) works from a prompt called the simulation brief, `prompts/sim_brief.md`. The cases below show what the brief directs in common situations.

**The parameter sheet is clear.** The sheet, `params.json`, is authoritative, so the agent implements it literally.

**The parameter sheet is ambiguous.** The agent adopts the simplest interpretation that stays faithful to the sheet. It then records that choice in two places, `run_log.txt` and the "Implementation choices" table of the report.

**A library would be convenient.** If it is not numpy, scipy or part of the Python standard library, it cannot be used in the simulation script, `simulate.py`.

**A scenario must be selected or a parameter value changed.** The script has to support an override for each purpose: `--scenario <id>` and `--set <param_id>=<value>`.

**The main run is ready to start.** The command is the following, with the number of simulations in place of `{{n_sims}}`:

```
python3 simulate.py --n-sims {{n_sims}} --seed 1 --out results.json
```

It is started in the background using bg.py, following the rules given for the agent's step. The reason is a tool limit: the agent's bash tool ends any single command after about 5 minutes.

**The run would not finish in under 60 minutes.** That command must complete from start to end within this limit. A longer run is divided into pieces, each of which writes a file of its own.

The two time figures serve different roles. About 5 minutes is the bash tool's cutoff for one command, while under 60 minutes is the requirement for the whole run.